**I've used the Anthropic Python SDK for a week and the exceptions confuse me. How are "never reached Claude" and "Claude's API said no" told apart?**

Each case has its own class, and both descend from `anthropic.APIError`. When the SDK can't reach the API, or the request times out, it raises `APIConnectionError`. When the API answers with an error response (a 4xx or 5xx status), it raises `APIStatusError`. Catch the two separately if you handle them differently:

```python
import anthropic

client = anthropic.Anthropic()
try:
    client.messages.create(
        max_tokens=1024,
        messages=[{"role": "user", "content": "Hello, Claude"}],
        model="claude-opus-5-6",
    )
except anthropic.APIConnectionError:
    print("unreachable or timed out")
except anthropic.APIStatusError:
    print("error response from the API")
```

A single `except anthropic.APIError` covers both.